Initiative and scope describe how far Claude Sonnet 5.5 goes on its own, and two inputs shape them: the effort level (the setting that controls how much the model thinks) and the request itself. Lower effort sometimes leads the model to check in with the user before a coding task is done. Higher effort, or a request with no clear boundaries, can lead it past what was asked. Developers have two levers for steering it: changing the effort level and writing instructions into the system prompt.